A yoga studio owner hosts classes through a custom Windows app, and attendees sometimes ask for automatic text of her instructions. Her freelance developer, Nkechi, wants to show the owner a notice whenever someone asks.

In the Zoom Windows Meeting SDK, the automatic speech-to-text feature is called live transcription, and its events arrive through `IClosedCaptionControllerEvent`. Two callbacks concern transcription requests, according to the Zoom plugin's Windows captions guide:

```cpp
virtual void onRequestForLiveTranscriptReceived(
    unsigned int requester_id,
    bool bAnonymous
) override;

virtual void onRequestLiveTranscriptionStatusChange(bool bEnabled) override;
```

The host receives `onRequestForLiveTranscriptReceived` when someone requests transcription. It carries an unsigned integer, `requester_id`, and a boolean, `bAnonymous`. Since the studio owner is the host, Nkechi puts the notice in that override. The second callback, `onRequestLiveTranscriptionStatusChange`, is called when the request status changes and passes a single boolean, `bEnabled`.